A session on Claude Code's self-hosted runner that sits waiting at the permission prompt of a nested subagent can be released as of version 2.1.349. Anthropic tells operators to use a `post-session` hook to save uncommitted changes. The runner option whose behavior was extended to cover this waiting state is:

```
--release-idle-session-min
```